# Incident review: a monitoring session that stopped at its first search

**Setup.** A team ran a news-monitoring agent on Claude Managed Agents. A coordinator agent delegated to roster agents (the agents it can call), and its `web_search` entry in `agent_toolset_20260401` carried an `allowed_domains` list and a `user_location`. The API had accepted that configuration when the agent was saved.

**Symptom.** A new session emitted `session.error` and moved to `idle`. The on-call engineer waited for an automatic retry that never came.

**Cause.** Acceptance at save time is not permanent. A session validates its `web_search` / `web_fetch` configuration again the first time it initializes the tool. When a setting that once passed has become invalid, the session reports the error and idles without retrying. Some checks depend on the provider instead of on syntax: a domain that Anthropic's crawler may not access, a `user_location.country` that is unsupported (that message ends `not a country the search provider supports`), or a `timezone` that is not a valid IANA value. Here, one listed site was no longer accessible to the crawler.

**Recovery, in order.**

1. The engineer removed the domain through a tools update on the session.
2. She made the same edit on the agent, so later sessions would start with the fix.
3. She sent a fresh `user.message` to get the session working again.

**Caveat for multiagent sessions.** A tools update on an idle session changes the coordinator's lists, and every thread picks them up from its next turn. It leaves a roster agent's own lists untouched; those remain what they were at session create.